**Why does the TRES invoice matching skill only offer me a handful of options for my transaction, and what will I see for each?**

The short list is deliberate. The tres-invoice-bill-matching skill in the TRES Finance plugin for Claude Code tells Claude to present at most 5 invoices or bills for a transaction, as a numbered list with the best fit first, reasoning that "too many choices is worse than too few." Each row shows the confidence tier, the dollar amount, the customer or vendor name, the `invoiceNumber` or `billNumber`, the due date, and the `primaryMatchFactors`, which are the factors behind the match, such as `amount_exact` or `contact_match`.